The as-tool example run folder in anthropics/single-agent-loop-kit holds these records:

- `plan/PLAN.md`: verdicts, the eval and its gaps, the break map, the baseline run and the one change.
- `plan/inventory.tsv`: one row per subagent, with the evidence behind its verdict.
- `results/probe/`: two conversations run before the baseline, on which the first token estimate rests.
- `results/baseline/`, `results/v1/`, `results/baseline-t01-t10/` and `results/v1-t01-t10/`: results for each variant.
- `as-tool-diagnostics.diff`: the code change behind v1, which applies to the example as it is now.